An architecture firm's sysadmin, Dele, is preparing sixty workstations for a Claude rollout overnight. He wants every prerequisite in place without machines rebooting in the middle of someone's late rendering job.

Cowork in Claude Desktop for Windows requires a Windows feature called the Virtual Machine Platform. Most endpoint management solutions can automate its installation, or Dele can enable it manually with this command:

```powershell
Enable-WindowsOptionalFeature -Online -FeatureName VirtualMachinePlatform -All -NoRestart
```

The `-NoRestart` flag suppresses the automatic restart, which suits a silent deployment and protects the running jobs. The feature, however, takes effect only after the machine restarts. Dele therefore has to schedule a restart through his management tool, at an hour he chooses. Until that restart happens, the Virtual Machine Platform that Cowork depends on is not active.